The Claude Tag Bundle Credentials endpoints belong to Anthropic's beta organization API. They all sit under one path, where `{bundle_id}` identifies the Bundle:

```
/v1/organizations/claude_tag/bundles/{bundle_id}/credentials
```

A Bundle holds credentials for the sessions that use it. The endpoints offer five operations on those credentials: list, create, get, update and delete.